**Duplicate display title: three fixes**

A duplicate display title arises when a new custom skill for Claude is given a `display_name` that an existing skill already has, which the Skills API does not allow. The Claude Cookbook custom Skills tutorial (published October 15, 2025, Anthropic Python SDK) offers three resolutions:

1. Delete the existing skill. This is recommended for testing, and it also deletes all of that skill's versions.
2. Use a different display title, for example one with a timestamp or version number added.
3. Update the existing skill with a new version.

```python
# Option 1
client.skills.delete(skill_id)
```